**A Tour of Three Sample Skills**

Anthropic's "The Complete Guide to Building Skills for Claude" illustrates its patterns with sample skills written in markdown. Three of them are toured here. In each, MCP means a connected service whose tools the skill calls.

*First stop: customer onboarding.* This sample demonstrates sequential workflow orchestration through numbered steps, each naming an example MCP tool. The account is created with `create_customer`. Payment is set up with `setup_payment_method`, and the workflow waits for payment method verification. Next, `create_subscription` takes the customer ID from Step 1, and `send_email` delivers the welcome email.

*Second stop: design-to-development handoff.* Multi-MCP coordination is shown in four phases, each tied to a different service. The Figma MCP handles design export, the Drive MCP handles asset storage, the Linear MCP handles task creation, and the Slack MCP handles notification.

*Third stop: payment processing with compliance.* This one illustrates Pattern 5, domain-specific intelligence, which is meant for skills that add specialized knowledge beyond tool access. A compliance check comes first, covering sanctions lists, jurisdiction allowances and risk level. The skill then branches:

```markdown
### Processing
IF compliance passed:
  - Call payment processing MCP tool
  - Apply appropriate fraud checks
  - Process transaction
ELSE:
  - Flag for review
  - Create compliance case
```

An audit trail logs all compliance checks, records processing decisions and generates an audit report. The guide's key techniques for Pattern 5 are domain expertise embedded in logic, compliance before action, comprehensive documentation, and clear governance.